Winning more customers like the best existing ones takes a prospect list and emails to send. With Claude's Small Business plugin (Pro, Max, Ultra, Team or Enterprise plan), look-alike prospects and the right contact person at each come from the lead-finder skill. Outreach and follow-up emails, tailored per prospect and written to sound like the sender, use Apollo or Clay, Gmail or Microsoft 365, HubSpot and Intuit Mailchimp by default; the skill that writes them is outreach-composer.